Before a response goes to a customer, a support team may want to know what that customer has raised in Chatway earlier. A request for customer history, repeat issues, account context or a handoff brief is served by one skill in the WooCommerce Customer Support by Chatway plugin for Claude. It reviews past interactions and previous issues ahead of the reply, and it is called `chatway-customer-context`.